Contract-related emails about a vendor are searched back 6 months and relevant team chat discussions back 3 months. The email search also takes in negotiation threads and NDA (non-disclosure agreement) or agreement attachments, while the chat search includes contract requests and legal questions concerning the vendor. Document storage is checked for executed agreements, redlines and drafts, and due diligence materials. These rules apply to connected systems under the vendor-check skill of Anthropic's Legal Productivity Plugin.